**Q: Which host does Claude Platform on AWS talk to, and what service name goes into the signature?**

Endpoints follow this pattern, with your AWS region in place of `{region}`:

```
https://aws-external-anthropic.{region}.api.aws/v1/...
```

Requests are signed with SigV4, the AWS request-signing scheme, and the service name used for signing is `aws-external-anthropic`. The same string begins the hostname, which makes the two easy to remember together.

Claude Platform on AWS is the Anthropic-operated way to reach the Claude Developer Platform through AWS infrastructure, and it is a separate service from Amazon Bedrock. The region is a required client setting with no default, supplied through `AWS_REGION` or a constructor argument.